**Getting the oldest Managed Agents sessions first**

Newest first is how Claude Managed Agents sessions are listed unless a request says otherwise, because the default sort is descending by creation time. A developer who wants to read sessions in the sequence they were created needs ascending results. In the Managed Agents beta, that choice is made on `GET /v1/sessions` with the `order` query parameter: `asc` for oldest first, or the default `desc` for the most recent first.